# Worked Example: A Conflicting Threshold During regulatory-legal Setup

Suppose a lawyer is running `/regulatory-legal:cold-start-interview`, the setup command of the regulatory-legal plugin in Anthropic's claude-for-legal repository. While answering a question, she states that a rule's threshold is X. Claude's understanding is that the threshold is Y.

The cold-start-interview skill covers this case. When a user gives a specific rule citation, statute number, case name, deadline, threshold, jurisdiction or registration number, and it is something Claude can sanity-check, the check is to happen before the value is written into the configuration. Here the check finds a conflict, so the skill has Claude surface it in this form:

> "You said the threshold is X; my understanding is Y — can you confirm which goes in the profile? `[premise flagged — verify]`"

The lawyer then confirms which value belongs in the profile. The same step applies if her statement conflicts with something she pasted earlier in the interview.

Consider what an unchecked error would touch. The plugin maintains a practice profile (watchlist, materiality thresholds and feed cadence), along with a gap tracker, a policy diff archive and a comment-period calendar. Every digest, diff and gap report reads from the configuration file, CLAUDE.md, that the interview writes. According to the skill, a wrong fact written into that file "propagates into every future output," and catching it during setup is "one of the highest-leverage moments in the product."

The same dependence explains why the skill pushes for specific answers as well as correct ones. It warns that a generic configuration produces a default watchlist, a default materiality threshold and a digest that treats every agency speech like an enforcement action, while specific answers lead to quieter, more useful digests.